A bakery owner watches Claude search for a link to her wholesale ordering system and come back with nothing. She concludes that no link exists anywhere. The discovery file of the build-connector skill, part of Anthropic's Small Business plugin, says that conclusion comes too early. The first search uses `ToolSearch`, the tool Claude calls to check whether it can already reach a product, and `ToolSearch` only finds connectors already configured for the current session. A miss therefore doesn't rule out a server that exists and just hasn't been added yet. For that reason the skill has Claude run a secondary check when `ToolSearch` comes up empty: a search of the MCP Registry, to see whether an MCP server for the tool exists anywhere in the open ecosystem.